**`ANTHROPIC_CONFIG_DIR`: pointing a client at the customer profile**

`ANTHROPIC_CONFIG_DIR` tells a client in a Linked billing agent sandbox where the configuration directory is, and `ANTHROPIC_PROFILE`, set to `customer`, picks the profile inside it. Setting the pair isn't sufficient, because any other credential can take precedence over the profile. Unset them all, including the `ANTHROPIC_API_KEY` and `ANTHROPIC_AUTH_TOKEN` environment variables and, for Claude Code, the `CLAUDE_CODE_OAUTH_TOKEN` variable and the `apiKeyHelper` setting. Linked billing is part of the Claude Platform OAuth beta.